**Q: My bug fix for the Anthropic Ruby SDK would be neater with one small new constructor option. I assume a tiny addition like that can ride along in the same fix?**

It shouldn't. The anthropic-sdk-ruby CLAUDE.md treats new public surface as a maintainer call rather than something to slip into a fix, and a constructor option is one of its explicit examples, alongside a `BaseTool` DSL keyword and an env-var name. Leave that decision to the maintainers. Look first at how the codebase solves similar problems, since the guide says "How do we already do this elsewhere?" is usually the first review question.